An engineer at a game studio is drawing the data-flow diagram for an agent that investigates failed builds. The agent's commands run on the studio's build machines, so his first draft shows no arrow leaving the studio at all. A colleague asks how the model can read a compiler error if nothing is sent to it.

The diagram needs that arrow. In a Claude Managed Agents self-hosted sandbox (an environment with `config.type: "self_hosted"`), tools execute in the studio's container while the agent loop stays on Anthropic's orchestration layer. Tool inputs and outputs still flow to Anthropic's control plane, because that is how the model sees results. If a bash command prints a build log, that printed output travels to Anthropic as the tool's result. Self-hosting changes where the command executes, and the results of tool calls continue to be sent back.